**`iss` and `aud` checks when an MCP server answers `401`**

`iss` (issuer) and `aud` (audience) are the token claims to inspect when a protected Model Context Protocol (MCP) server gives every token a `401`. Decode a test token. Its `iss` must be exactly the same as the issuer the server is configured with, `ISSUER` in the MCP authorization guide's example servers. Its `aud` must contain exactly the expected audience, which is `http://localhost:3000/mcp` in those examples. Check too that the two servers' clocks agree. A token that isn't a JWT calls for opaque-token handling instead.